Whether the key events in a Google Analytics 4 (GA4) property reflect real results can be tested from several angles: which events are key events, whether every one of them fires, whether anything is double counted, what counting method applies, and whether events fire on page load. A skill that runs through these points is included in the Claude plugin Google Analytics Skills by PaidSync.ai under the name ga4-key-events-check.